A dashboard that breaks Claude Code telemetry down per cloud session shouldn't group on `session.id`. The value to key on is the session's `CLAUDE_CODE_REMOTE_SESSION_ID`, which can also be turned into the session's transcript URL. Claude Code exports that value by default on metrics and events from sessions in a cloud environment, under the OpenTelemetry attribute name `ccr.session.id`.